Tokenization is the first of the four stages Claude uses to process a request sent to the Anthropic API, whichever model the request names (for example "claude-haiku-4-5"). It breaks the input text into smaller chunks called tokens. A token can be a whole word, part of a word, a space, or a symbol. Thinking of each word as one token is a simplification that helps when learning the process.